**We're moving our product onto Claude Managed Agents. Can customers keep paying for their usage?**

*Today they pay through Linked billing on the Messages API, and I'd hate to lose that.*

Not for the agent usage. Claude Managed Agents can't bill a customer through Linked billing, the Claude Platform OAuth beta in which a customer's linked Claude organization pays for requests that your app marks. Message Batches can't either, so usage on both has to be paid by your own organization. An organization that Anthropic has limited to billing customers can't use them at all.

If you need customer billing on an endpoint that lacks it, contact Anthropic support and ask for that endpoint: https://support.claude.com/en/articles/9015913-how-to-get-support.